**Listing controls that miss the recommended value**

*To find settings we still need to change, I drop every Compliance API Security posture control with `rating` equal to `passed`. Whatever passed already matches the recommendation, right?*

That filter can hide controls that don't match. `rating` is the result, and it is derived from `status`, the field that gives the reason. Several statuses lead to `passed`. One is `failed_check_accepted_risk`, where the automatic check fails and an accepted risk is in effect. The documented example has such a control (abridged):

```json
{
  "id": "directory_sync_enabled",
  "status": "failed_check_accepted_risk",
  "rating": "passed",
  "current_value": "Off",
  "desired_state": "On"
}
```

Directory sync is off, the recommended value is on, and the rating is still `passed`. Inspect `status` before discarding a control, and keep the `failed_check_accepted_risk` ones on your list.